**Q: What happens to my Claude Tag gateway sample if the token issuer goes down for a few hours?**

It keeps verifying tokens until the signing keys it fetched get too old. The sample (anthropics/claude-tag-wif-gateway-sample) trusts an issuer's keys for at most one hour after the last successful fetch. This is the key age limit, `MAX_KEY_AGE_SECONDS` in `gateway/constants.py`. Past the limit, the gateway answers 503 for that issuer's tokens until a fetch succeeds. The point is that an issuer outage cannot keep a withdrawn key accepted indefinitely.

Fetches happen only when a request arrives. A gateway that has been idle for longer than the limit refetches on its next request, and it answers 503 if that fetch fails.